Priya, a data engineer, left Claude halfway through refactoring a pipeline on her team's Linux server. Later she connected again from Claude Desktop and found that the reply had stopped mid-turn. Her administrator had just rolled out a new device policy, and she wonders whether the conversation is lost.

This is the expected first-connection behavior of `sshHostProgramsPreinstalled`, the Claude Desktop key for SSH remote sessions on hosts where an administrator has preinstalled the remote server and Claude Code. The first time a device with the key on connects to a prepared host, Claude Desktop ends the remote server that it had started from the home directory, along with the work under that server. A turn in progress is cut off. Priya can resume the conversation afterward. Administrators avoid the interruption by warning users and delivering the key when nothing is running on the hosts.